Private offer acceptance marks the point where discounts begin on Claude Platform on AWS, the Anthropic-operated Claude API billed through AWS Marketplace. Usage incurred earlier can't be discounted retroactively. Two instructions follow. A customer with an existing Amazon Bedrock private offer should contact their Anthropic or AWS account representative before signing up, so the discount applies from the first request. A customer whose move from an existing Anthropic organization involves a private offer should complete sign-up before that offer is accepted.